**Q: I assumed any server Claude Desktop provides would always be tagged `"sdk_host_builtin_mcp"` in Claude Code's telemetry, yet some of those calls say `"mcp"`. Bug?**

That's expected. On the `claude_code.tool_decision` OpenTelemetry event, the `tool_source` value `"sdk_host_builtin_mcp"` applies to a server Claude Desktop provides in-process only when Claude Desktop owns the session. Ownership has two conditions. Claude Desktop started the session from one of its own entrypoints (`claude-desktop`, `claude-desktop-3p` or `local-agent`), and the session isn't a nested child.

Nested sessions, including sessions that Claude Code itself spawns, report those same servers as `"mcp"`. One server can therefore appear under both labels, depending on which session called its tool.